**Using `display: "titles"`. How many titles should I expect per update block?**

One at most. On Claude models that write progress updates as `thinking` blocks (a beta Claude API feature, supported by Claude Opus 5.5 and Claude Fable 5.2 among others), thinking `display: "titles"` gives an update block no more than a single thinking title. The block can also be empty, in which case you render nothing.

Handle one special case. A response that stops on `max_tokens`, `model_context_window_exceeded` or `stop_sequence` shortly after a tool call or result can end with a stand-in update block. Under `"titles"`, its text is `This part of the response was interrupted before it finished.` followed by a newline. Responses made with Resumable Messages turned on don't include that block.